Whatever text comes back from `claude-opus-5-6`, a wedding-speech app drops straight into the customer's editor. Most toasts are fine, but some stop halfway and a few aren't toasts at all.

The missing step is reading `stop_reason`, the field in every successful Claude Messages API response that explains why generation stopped. Its value points to one of four actions:

- **Use the output as it is**, as with `end_turn`, a natural finish.
- **Continue the conversation**, for example by returning a tool result after `tool_use` or sending the assistant content back after `pause_turn`.
- **Retry**, for example with a higher limit after `max_tokens`.
- **Fall back to another model**, after reading `stop_details` on a `refusal`.

In the Python SDK the value is `response.stop_reason`. Requests that enable Resumable Messages (beta), where one turn can span several requests, follow that feature's own steps for `max_tokens`, `tool_use`, `pause_turn`, `refusal` and `model_context_window_exceeded`.